**Q: If I list only two tools under `tools` in my MCPB manifest, that stops the server from exposing any others, correct?**

No. In a v0.4 manifest for MCPB, the format that bundles a local stdio MCP server with its runtime, `tools` and `prompts` are optional declarative lists meant for marketplace display. They are not enforced at runtime, so listing two tools places no limit on what the server offers once it runs. When tools are dynamic and can't be listed statically, the manifest has a separate flag to say so, with a matching one for prompts:

```json
"tools_generated": true,
"prompts_generated": true
```

Set `tools_generated` to `true` for dynamic tools and `prompts_generated` to `true` for dynamic prompts.